A consultancy builds a supply-forecasting assistant in its own Anthropic account, then hands the product to a client who has a separate one. The handover script copies saved Claude Fable 5.2 conversations, reasoning included, so the client can continue them.

The reasoning portion, held in thinking blocks, may not carry across. At the November 9, 2026 launch, thinking blocks from Claude Fable 5.2 and Claude Mythos 5.2 worked only in the account that produced them or in an account linked to it. The question for the handover is whether the client's account is linked to the consultancy's. If it is, the blocks work there. If it isn't, the copied thinking blocks don't work, and the script's author should not count on them when the client resumes a conversation.